Rafael, a growth lead at a mobile app company, grouped his heaviest spenders together, labeled them power users, and discovered that they bring in far more revenue than everyone else. He wants to present this as a finding.

The result was built into his grouping. The `/validate-data` skill in the data plugin of Anthropic's knowledge-work-plugins repository calls this selection bias in segmentation: segments are defined by the outcome being measured, which creates circular logic. Its examples are "Power users generate more revenue," where users became power users by generating revenue, and "Users who completed onboarding have higher retention," where those users self-selected.

The skill says to define segments based on pre-treatment characteristics, not outcomes. Rafael should group users by traits they had before the behavior he is measuring, then compare revenue across those groups.